**Worked example: is early compaction worth it on Claude Fable 5.1?**

A coding agent on the Claude API compacts its history, meaning it shortens the conversation, whenever the history reaches 200,000 tokens. The team chose that trigger to save money and now wants to check the reasoning for Claude Fable 5.1.

*Step 1: price the cached history.* On Claude Fable 5.1 a prompt cache read costs $0.25 USD per million tokens, which is 2.5 percent of the model's input price. Reading 200,000 cached tokens therefore costs 0.2 × $0.25 = $0.05. The rate is specific to this model, because cache read pricing differs from one model to another.

*Step 2: reconsider the trigger.* At that rate, compacting early can be the wrong trade-off between cost and intelligence. The team decides to experiment with later compaction points.

*Step 3: inspect the method.* Their code overwrites the oldest turns with a summary and keeps the recent turns, thinking blocks and all. Summarizing in place has two costs. It fails the prefix check, the API's test that everything before a thinking block is unchanged, and it invalidates the prompt cache from the changed point onward. Swapping the system prompt mid-session, or injecting and removing per-turn reminders, would do the same damage.

*Step 4: pick a safe method.* One option is to stop trimming in their own code and let server-side compaction or context editing do it, which keeps the history they send append-only. If they keep compaction on the client, one approach is a clean restart: the whole history is replaced with a single summary message plus the new user turn, and nothing else. No thinking block survives the replacement, so none can fail the check, and Claude Fable 5.1 thinks afresh on the compacted conversation.